**Choosing a WSL2 fix by Windows version (Claude Code and JetBrains)**

Your Windows version determines which fixes are open when Claude Code in WSL2 shows "No available IDEs detected" for a JetBrains IDE. Windows 10 users should use a Windows Firewall rule for WSL2 traffic. Windows 11 22H2 and later offer a second option, changing the WSL2 networking mode in the `.wslconfig` file in the Windows user directory:

```ini
[wsl2]
networkingMode=mirrored
```

Follow the edit with `wsl --shutdown` in PowerShell to restart WSL. This option is called mirrored networking.